An aquarium's education team wants a complete field guide to its species from one request. After the Go developer raises the output limit, the call fails instantly, and the outbound proxy shows no traffic to Anthropic at all.

The refusal comes from the Anthropic Go SDK itself. Before a non-streaming Messages request goes out, the SDK uses `MaxTokens` to estimate how long it could take. An estimate above 10 minutes means the request is held back, and `client.Messages.New()` returns `streaming is required for operations that may take longer than 10 minutes`.

Two fixes exist. The recommended one is switching to `client.Messages.NewStreaming()`. The other is passing a non-zero `option.WithRequestTimeout()` directly to the client or the request, long enough for the response, though an idle connection can still drop.